**The `unsupported` plugin source type**

`unsupported` is a parse-time placeholder inside Claude Code, not a plugin source type that a maintainer may write. A plugin source is the `source` value of an entry in `marketplace.json`, and it says where Claude Code fetches that plugin. If an entry uses the placeholder, `claude plugin validate` reports an Error against `plugins[i].source`:

```text
source.source: 'unsupported' is a parse-time placeholder and cannot be authored
```